To learn which employee produced a given Office agent trace on Amazon Bedrock, Google Vertex AI or a gateway, you cannot read an email address off the span, because these direct provider deployments export no user identity to the custom OpenTelemetry collector. The link has to come from your own identity provider. Take its session logs and join them with the exported spans. The span attributes to correlate on are `session.id`, an opaque identifier for the session, and `document.url`, the address of the Office document that was open.